`generate-changelog`, the custom command in the anthropics/claude-agent-sdk-python repository that has Claude write the changelog for a new release version, ends with a commit step. Once CHANGELOG.md has been updated, Claude is told to commit the changes using this message:

```
docs: update changelog for v{new_version}
```

In the message, `{new_version}` is a placeholder for the version being released, and it follows the letter `v`.